Reading the transcript one sentence per line is a way to check Deepgram's output before asking Claude for interview questions in the Claude Cookbook's April 10, 2024 Python notebook. The approach is simple string handling: break the transcript, held in `result`, at each period, then print each fragment followed by `"."`.

```python
result = result.split(".")
for sentence in result:
    print(sentence + ".")
```

The file being read is whichever one the `OUTPUT` variable names, `transcript.json` in the notebook, and it needs to be loaded in the content directory. This logic lives in Step 4, in the function called as `print_transcript(OUTPUT)`.